**Q: My guess is that the debugging prompt in Anthropic's re:Invent 2025 coding agent demo tells the agent to jump in and try fixes quickly, since stopping to reason just burns time. Is that how it works?**

It says the opposite. The Debugging Guide for Autonomous Development, at `prompts/DEBUGGING_GUIDE.md` in the archived repository `anthropics/riv2025-long-horizon-coding-agent-demo`, has the core principle "Think First, Act Second." Its instruction to the demo's coding agent is: "ALWAYS use the Think tool before attempting to solve any problem." In the guide's examples, using the Think tool appears as a `[Think]:` block where the agent writes out its analysis.

The guide's reasoning is that "Thinking is not overhead - it's an investment that prevents cascading failures." Its closing reminders repeat the point: "Thinking time is not wasted time."